`description`, an argument of `client.beta.agents.create` in the Python SDK, tells a Claude Managed Agents (beta) coordinator three things about a specialist: what it does, which inputs to hand it, and what it reports back. The coordinator picks whom to spawn from each roster entry's name and description. A concurrency reviewer's version asks for changed file paths and invariants, promises file:line evidence, and invites several spawns on one change:

```python
description="Read-only reviewer for race conditions, deadlocks, lost updates, and retry/idempotency bugs. Give it the changed file paths and the invariants that must hold; it reports findings with file:line evidence. Spawn several on the same change for independent reviews."
```